**Automation Rate and Resolution Rate Compared: The Gradient Labs Approach**

Gradient Labs, which builds AI customer support for financial institutions on Claude, distinguishes two ways of measuring success.

**Automation percentage.** This figure can look strong while saving little time. Dimitri Masin, Neal Lathia and Danai Antoniou saw this during their time at Monzo: companies claimed 40-50% automation, but they had automated only simple queries that required minimal time in the first place. The real opportunity was in the complex, time-consuming queries, whose automation has meaningful operational impact.

**Resolution rate.** This figure refers to queries handled end to end without human intervention. Gradient Labs prioritizes it rather than focusing solely on automation percentages. "We focus on achieving 80-90% resolution rates, which leads to real operational savings," said Masin.

**Reported results.** Anthropic's customer case study on Gradient Labs stated that, with Claude, the company achieved 80-90% resolution rates for customer support automation. Customer satisfaction outcomes were as high as 98%.

**How pricing fits.** Gradient Labs uses an outcome-based pricing model, which includes tiered pricing for more complex resolutions. This structure aligns the company's incentives with its customers' goal of reaching higher automation rates. The case study described the pricing as profitable and said that it enables teams to automate complex resolutions.

The case study summed up the contrast this way: competitors might automate simple queries with minimal impact, while Gradient Labs' high resolution rates translate to substantial time savings for financial institutions.